Every attempt by Arjun's Model Context Protocol (MCP) client to fetch the output of a long data analysis returns an error. The client asks for it right after starting the job.

The server is behaving correctly under SEP-1686 (Tasks, created 2025-10-20), the historical record of the experimental tasks feature in the `2025-11-25` specification. A task wraps a request so that its result can be fetched later. The receiver must return results from `tasks/result` only when the status is `completed`, and must return an error for any other status, including `working`, `failed` and `cancelled`. Arjun should poll `tasks/get` until it reports `completed`, then send:

```json
{
  "jsonrpc": "2.0",
  "id": 4,
  "method": "tasks/result",
  "params": {
    "taskId": "786512e2-9e0d-44bd-8f29-789f320fe840",
    "_meta": {
      "modelcontextprotocol.io/related-task": {
        "taskId": "786512e2-9e0d-44bd-8f29-789f320fe840"
      }
    }
  }
}
```

He may repeat the call for the same task while it remains available. The draft specification moves tasks into the `io.modelcontextprotocol/tasks` extension (SEP-2663).